Code that handles only the first `tool_use` block in a response breaks as soon as Claude's computer use toolset, `computer_toolset_20260801`, returns several actions in one turn. The remaining blocks of that batch go unanswered, and the follow-up request is refused, since every block requires its own `tool_result`. The rejection from the Claude API is an `invalid_request_error`.